A developer may need ideas for store screenshots, a review of the ones already made, a plan for an A/B test that compares a variant against the existing version, or help getting a release ready. One entry in the Claude marketplace lists all four: AppScreens. Its description presents inspiration, audits, test planning and release preparation as included alongside its main task of making editable screenshots for the App Store and Google Play.